**What a `BetaFilePolicy` is responsible for**

A `BetaFilePolicy` covers one task for uploads and one for downloads in the beta browser toolset of the Claude Python and TypeScript SDKs. On the upload side, it vets the paths and document IDs of every upload. On the download side, it determines whether the path of a downloaded file is visible to Claude. For a remote browser, meaning one with no filesystem in common with the SDK's process, have the browser refuse downloads unless the confined download setup exists on the browser's own host.